A shared spreadsheet at a property-listings startup asks admins to write down, by hand, each time they switch Claude Console's activity recording off or on. Half the rows are blank, and the developer who maintains the team's operations dashboard wants a reliable replacement.

Claude Console already produces that record. When the Compliance API is turned off, or back on, in Claude Console, the change appears in the Activity Feed (the Compliance API's log of organization events) as this activity:

```
org_compliance_api_settings_updated
```

It shows who changed the setting and when. The dashboard can read the Activity Feed and display these activities in place of the spreadsheet.

The off switch doesn't hide itself. Other activity is not recorded while the Compliance API is off, but this activity is an exception, so the disable is captured. Access Transparency events are the other exception.